# How to Handle a New Hire's Payroll Details with the hiring-screener Skill

This guide follows the gotchas file of the hiring-screener skill in Anthropic's small-business plugin (GitHub repository anthropics/knowledge-work-plugins). It covers the moment after an owner has chosen a candidate and the person's details need to reach payroll.

**What to avoid.** The file names "auto-creating the payroll record" as a failure mode. Its bad example is pushing the new hire to Gusto as part of the onboarding checklist.

**Why the step is treated carefully.** Three fields carry legal and tax consequences, according to the file: pay rate, classification and start date. Classification here covers questions such as whether the worker is an employee or a contractor, and whether they are exempt or non-exempt. The file warns that a misclassification discovered six months later is expensive, and that by that point nobody remembers who typed it.

**The steps the skill gives Claude:**

1. Put the exact values in front of the owner.
2. Confirm each value with the owner, one by one.
3. Hand off only once those confirmations are in.

**When classification is uncertain.** If employee-versus-contractor or exempt-versus-non-exempt is genuinely unclear, the skill tells Claude not to pick one. Claude is to state that the answer is unclear and direct the owner to their accountant.

Suppose an owner confirms the pay rate and the start date but cannot say whether the new person counts as a contractor or an employee. Under these instructions Claude says plainly that the classification is unsettled, points the owner to their accountant, and does not fill in a guess to finish the checklist. The plugin's README makes a related point for all of its skills: the plugin does not provide financial, tax, legal, or HR advice.